**A directory tour of anthropics/financial-services**

The repository behind Claude for Financial Services collects reference agents, skills and data connectors for investment banking, equity research, private equity and wealth management, which its README calls the financial-services workflows that Anthropic sees most. Its layout has four main directories.

**`plugins/`** is split three ways. `agent-plugins/` holds the named agents, with one self-contained plugin for each. `vertical-plugins/` holds skill and command bundles organized by financial-services vertical, along with MCP (Model Context Protocol) connectors. `partner-built/` holds plugins written by partners, namely LSEG and S&P Global.

**`managed-agent-cookbooks/`** serves deployment as a Claude Managed Agent and contains one directory per agent. Here a developer finds `agent.yaml`, leaf-worker subagents, steering-event examples and per-agent security notes. A template in this directory points to the same system prompt and skills as the matching plugin.

**`claude-for-msft-365-install/`** contains admin tooling to provision the Claude Microsoft 365 add-in.

**`scripts/`** contains five files:

```
deploy-managed-agent.sh
check.py
validate.py
orchestrate.py
sync-agent-skills.py
```

Of these, `orchestrate.py` relates to multi-agent deployments. It is offered as a reference event loop, and it routes `handoff_request` events from one agent to another through the user's own orchestration layer.